The weekly token total for a subtitle-translation service looks far too high for its traffic. Its developer wrote a query that adds up every token count found in the monitoring data, on the theory that each row describes separate work.

That theory doesn't hold for Claude API OpenTelemetry traces. A trace records a request through your system, and one request produces several spans, or steps. With both Anthropic SDK and API tracing on, a Messages API request has an `anthropic.messages.create` client span, a server span of the same name inside it, and a span for each model request beneath that.

A request's token usage is recorded on several of its spans. Summing over all spans therefore counts the same tokens repeatedly. The query has to be rewritten so that each token is counted once, instead of totalling every span in the trace.